**Q: I'm product counsel preparing for my first assessment with the claude-for-legal AI governance plugin. What should I know about the people our system touches?**

The intake in the `aia-generation` skill (Anthropic's `ai-governance-legal` plugin) has a "Who's affected" group of three questions. First, does the AI's output act on employees, customers or third parties? Second, if the AI produces an error, such as a false positive, a false negative or a hallucination, who bears the harm, and what is the worst realistic case? Third, are any vulnerable groups disproportionately in scope? The skill names minors, job applicants, people in financial distress and patients as such groups. Claude is told to get these answers before writing anything.